An accountant lets Claude run code on an attached ledger in Chat in Claude Desktop on third-party (3P), and asks what else that code can see.

The code runs in the advanced file analysis sandbox, an isolated local virtual machine. It sees:

- the conversation's attached files, read-only
- its scratch directory, writable
- its own transcript and saved tool results, such as connector results, read-only
- the memory that the conversation uses, read-only
- reference material bundled by the app, read-only
- the project's folders, read-only, for a conversation inside a project

No other user folders are visible, and neither are other sessions' working directories or transcripts. One caveat matters: the conversation's own transcript and saved tool results can include text that Claude read from the user's other chats and tasks, so the sandbox can see that text.